**Deactivate** on the **Users** page of the Claude government organization admin portal refuses sign-in to an account, but it is not enough by itself when the organization's directory also lists the person. An active directory entry with the same email address can give that person access again. For anyone the directory lists, deactivate or remove them in the directory as well as deactivating the account in the portal.